After a checkup, a retired carpenter named Dong-hyun has a page of blood test numbers he cannot interpret, only a hazy memory of what the doctor said, and a question about whether his blood pressure has shifted over time.

The athenahealth (beta) listing on the Claude marketplace names three kinds of requests that match his needs. Once Claude is linked to his athenahealth medical record through the athenaPatient MCP connector, he can ask it to explain a lab result, to review what happened at a recent visit, or to create charts of lab values or vitals. Blood pressure and heart rate are the vitals the listing gives as examples.

Dong-hyun might therefore write, "Explain my latest lab result," then "What happened at my last visit?" and finally "Chart my blood pressure and heart rate." The listing adds that Claude doesn't diagnose conditions and refers medical advice to his care team.